Code that parses Claude Code Review spend limits from the Claude Compliance API has to handle two units. The default monthly limit, which applies to every repository that lacks its own limit, arrives as a number of US cents and is missing altogether when the organization has no default. The limit for a single review arrives as a string in USD. Both are on the `claude_code_review_config_updated` activity: the monthly default is `repo_monthly_limit_usd_cents`, and the per-review limit is `per_review_limit_usd`.